Trial grades for a chess app's move commentary, written by Claude, sit in a scratch text file. The developer plans to message the club coach a short recap and ask for approval.

The build-eval workflow (`/claude-api build-eval`) does it differently. A grading pilot, the small trial batch used to approve the grader, is written in the same on-disk shape as the full eval run, with `results.jsonl` rows and one trace file per case:

```
.claude/hillclimb/<flow>/baseline/
    results.jsonl
    traces/<id>_rep0.json
```

Running the report builder on the flow directory then produces `report.html`. That file, rather than a chat summary, is how the pilot gets reviewed. The developer moves the trial cases into this layout, builds the report and hands it to the coach, who opens each case and judges whether the grades match the commentary.